An absorbance reading of 0.892 mAU in well A2 of plate ELISA_001 is stored in ASM JSON as one measurement entry:

```json
{"well-location": "A2", "absorbance": {"value": 0.892, "unit": "mAU"}}
```

Flattened, it becomes the single row `ELISA_001,A2,0.892,mAU`. The `plate_id` column is filled from `plate-identifier`, `well_position` from `well-location`, and the absorbance object's value and unit land in separate `absorbance` and `absorbance_unit` columns. Every other well gets its own row in the same way. This is the simplified plate-reader example from the flattening guide of the instrument-data-to-allotrope skill in Anthropic's Bio-Research plugin.